**Q: I'm new to running EV chargers and don't know where to begin when a session ends with no energy delivered. Does the Monta plugin for Claude offer any guided procedure?**

Yes, through its `monta-charging-operations` skill. That skill provides step-by-step workflows for EV charging operators who use Monta. Its description in the Claude marketplace listing says to use it when someone wants to investigate a failed, stuck or zero-kWh charge, meaning a charge that delivered zero kilowatt-hours of energy. That last case is yours. The skill also applies when you want to check why a charger is offline or in error. It is one of four skills included in the Monta plugin.